The developer of a pet-grooming appointment assistant registered the company's Amazon S3 bucket an hour ago. Her provisioning script still prints `pending_configuration`, and she wonders whether the registration went wrong.

It didn't. For customer-owned storage in Enterprise Frontier Safeguards (EFS), a beta feature, that Admin API `status.type` value means the bucket is registered but not yet activated. The Claude Console labels the same state **Needs setup**, and the label remains until **Test setup** passes.

Her next step is to get **Test setup** to pass. Afterward, as long as no workspace uses the bucket, the Console shows **Ready** and the Admin API returns `available`. A script that waits for setup to finish can treat the move from `pending_configuration` to `available` as the sign that the bucket has been activated.